**How a tunnel is recognized in the Console**

When you look through the agent MCP server picker, the tunnel list or a detail page in the Claude Console, the label you see for a tunnel is the one typed at creation. An address such as `abcd1234.tunnel.anthropic.com` also exists, but it arrives automatically. For MCP tunnels on Claude Platform, in research preview, the typed label is the mandatory tunnel name, and the assigned address is the tunnel domain.